**Asking Claude a question about a document image**

*I don't need the whole page typed out. I just want one answer from it. Do I have to transcribe first and then ask?*

You can ask directly. Claude goes beyond transcription and answers specific questions about information in unstructured documents, a task called document QA (question answering). Send the image with your question as the text block. In the Claude Cookbook transcription notebook, which uses the Anthropic Python SDK and `claude-opus-5-5`, an image of a page went in with the question "Which is the most critical issue for live rep support?" Claude's recorded answer drew on the hierarchy-of-importance pyramid pictured on the page and named Product Quality/Liability Issues.